After an audit turns up setup problems in Google Analytics 4 (GA4), the corrections may involve marking or unmarking key events, registering custom dimensions, linking Google Ads, setting data retention or adjusting enhanced measurement. A Claude skill can make such changes, but it proceeds one change at a time, and each change is approved. The skill is ga4-tracking-fix, from the plugin Google Analytics Skills by PaidSync.ai.